A paid-ads specialist at an online furniture shop downloads spend figures from each platform daily to check whether the month is on track. Austin Lau of Anthropic described this chore, budget pacing, in his June 3, 2026 article. Many performance marketing teams, he wrote, track daily spend and run rate in Google Sheets, either exporting each channel's spend manually or paying for a third-party tool to extract, transform and load the data. Lau instead connects Claude Cowork to Google Ads and Meta Ads and creates a live artifact, basically an HTML dashboard, in the desktop app. It automatically pulls in daily spend and calculates pacing. He tells Claude in plain English how to filter campaigns and what to look out for, and because the ad platforms are integrated through connectors, he can update the dashboard at any time.